A contractor named Priyanka has inherited a half-finished Zoom Virtual Agent project and a long list of settings with no labels. Some seem to belong to the embedded web agent, others to a script that syncs the knowledge base through an API, and she wants to sort them before changing anything.

The virtual-agent skill in the partner-built Zoom plugin, which lives in Anthropic's knowledge-work-plugins GitHub repository, includes an environment-variables reference that draws this line. It splits the variables into two groups:

- **Web Embed Runtime:** `ZVA_API_KEY`, `ZVA_ENV`, `ZVA_CAMPAIGN_ID` and `ZVA_ENTRY_ID`.
- **Knowledge Base API Automation:** `ZOOM_ACCOUNT_ID`, `ZOOM_CLIENT_ID`, `ZOOM_CLIENT_SECRET`, `ZOOM_ACCESS_TOKEN` and `ZVA_KB_ID`.

Priyanka can file each setting under one of the two headings. The first group covers the embedded web agent, and the second covers automation against the knowledge base API.